**Q: How are the recommendations at the end of a growth-pulse report chosen and ordered?**

In Anthropic's Small Business plugin, the growth-pulse skill has each report end with exactly three actions. Every action needs three parts: what to do, specific enough to start today; why, meaning the number from the report that justifies it; and what it's worth, the rough size of the opportunity or risk. Claude ranks them by size of impact, not by ease, on the reasoning that owners can judge what is easy but only the report can show what is big.

One exception applies. If the honest answer is that nothing needs to change, Claude is told to say that, because manufacturing three actions every week trains the owner to ignore them.